**Q: anthropic-version header on the Claude Enterprise cost report: required or not? What value?**

Optional. On the legacy Claude Enterprise cost report endpoint, `GET /v1/organizations/analytics/cost_report`, the `anthropic-version` header is an optional string. Anthropic's documented curl example does include it, with the value `2026-10-21`:

```bash
curl -G https://api.anthropic.com/v1/organizations/analytics/cost_report \
    -H 'anthropic-version: 2026-10-21' \
    -H "Authorization: Bearer $ANTHROPIC_API_KEY" \
    -d 'starting_at=2026-09-01T00:00:00Z'
```

What you can't skip is access: the organization has to be on a Claude Enterprise plan, and the API key has to carry the `read:analytics` scope. Because this report is legacy, new integrations should use `GET /v1/organizations/analytics/cost` in the Usage and Cost Analytics API.